**Parser finds nothing after a code execution upgrade**

*I swapped `code_execution_20250522` for `code_execution_20250825`, and requests succeed, but my handler that looks for `code_execution_result` never fires anymore. Did I break something?*

Your handler is watching for a type that current versions don't send. Once you move from the legacy Python-only code execution tool to a current version, the Claude API stops sending the previous Python execution response blocks. It sends new response types instead: `bash_code_execution_result` for Bash commands and `text_editor_code_execution_*_result` for file operations.

Any code that parses responses programmatically needs a review as part of this upgrade. Update the handler to recognize the Bash and file operation types, which all three current versions share.